Keys for an insurance-quote explainer come out of a shared secrets store with labels like "new" and "new2". The developer on call needs to know which part of the company's Claude Platform account a live request really runs in.

The answer arrives with the response. Claude API responses carry an `anthropic-workspace-id` header next to `request-id` and `anthropic-organization-id`:

```http
HTTP/1.1 200 OK
request-id: req_018EeWyXxfu5pfWkrYcMdjWG
anthropic-organization-id: 0d0e7a3b-52f1-4c7e-9a51-3f6f2f7c1b9e
anthropic-workspace-id: wrkspc_01JwQvzr7rXLA5AGx3HKfFUJ
```

A workspace is a subdivision of an organization for a project, environment, or team. The header's value, which starts with `wrkspc_`, is the ID of the workspace that the API key or access token resolved to. It appears for the default workspace as well. It is missing when the credential resolves to no workspace, as on Admin API requests, or when the request fails before authentication completes, as with a 401 error.